**Claude for Government web portal only shows me my own account pages. Is something failing to load?**

If you are a regular user with no administrative role, that view is correct and complete. Signing in to the Claude for Government web portal takes such a user straight to the Account portal, the area for viewing your own details, and it is the only part of the web portal you will see. It holds the **Account**, **Usage**, and **Sessions** tabs. Organization owners have a different starting point, since they land in the organization admin area. You can check which role you hold on the **Account** tab, and questions about your access go to your organization's owner.